Claude can explain the science behind an exercise routine as a follow-up to creating it. On request, it researches the biomechanics of the injury, explains which structures are involved, and shows how each exercise targets a specific part of the problem. A user might ask about the anatomy of patellar tendinitis and then how every exercise in a knee routine addresses it. Claude's research on these questions does not replace medical advice.